**I'm writing error handling for Claude Opus 5.6 on two platforms, the Claude API and Google Cloud. Is a data retention failure the same status code on both?**

No, so handle two codes. Claude Opus 5.6 requires 30-day data retention unless your organization is eligible for zero data retention (ZDR) with it, and the platforms report an unmet requirement differently:

| Platform | Error |
| --- | --- |
| Claude API | 400 |
| Claude Models on Google Cloud (Google managed) | 403, until you turn on data sharing |

The Google managed case has one exception. A Google Cloud project that is approved to use the model with ZDR is exempt and doesn't have to turn on data sharing. On the Claude API, other invalid settings can also return a 400, so the code alone doesn't identify retention as the cause.